Releases 0.18.0 and earlier of self-hosted Claude Managed Agents refuse the database after either of two events. One is an agent starting a dynamic workflow run, even a run that failed. The other is all of your servers having had the `skills.store` setting at the same time, even if you removed it later. Setting `workflows.enabled` to `false` prevents a first dynamic workflow run.